**Exercises: predict the outcome**

Four short situations follow, all on a server running self-hosted Claude Managed Agents. They involve risk detection, whose checks review agent sessions, and **Auto-pause**, its setting for pausing agents automatically. Work out each result before reading the answer.

**1.** An administrator plans to click **Turn on for all agents** and trim the agent list a few minutes later. What has happened by then?

*Answer:* The first check has already started, because it begins at the click. Recent session content is being sent to the inference provider, and the calls are billed to the organization. Agents to exclude should be unchecked before clicking.

**2.** An auto-paused agent is resumed with **Resume** on its page. Is it back to its earlier state, and is it safe from another pause?

*Answer:* Neither holds. The sandboxes that the pause ended stay gone, and the next check can pause the agent once more. Resuming is an administrator's action.

**3.** On Docker Compose, an operator sets `serve: false` under `risk_detection` in the settings file, while `.env` still contains a `CMA_RISK_DETECTION__SERVE` line. Which one decides?

*Answer:* The `.env` line overrides the file. The operator has to delete that line and then follow the Docker Compose restart step so that the file's setting applies.

**4.** The operator from exercise 3 is about to delete the line and restart, and two agents are currently paused. One of them is still needed. What comes first?

*Answer:* An administrator resumes the needed agent. After risk detection is turned off on the server, the console can't resume paused agents, so the resume has to precede the change.